Grace manages a data team that uses Claude Code through Amazon Bedrock. Her AWS lead has decided that nightly automation should run on one Bedrock tier of service and daytime interactive work on another. Grace wants to apply that decision without editing any code.

The Claude Code environment variable `ANTHROPIC_BEDROCK_SERVICE_TIER` selects the Amazon Bedrock service tier. It takes one of three values: `default`, `flex`, or `priority`. Because a shell variable lasts for its terminal session, each job can choose its own tier. The nightly script sets it before launching:

```bash
export ANTHROPIC_BEDROCK_SERVICE_TIER="flex"
```

For daytime work, an analyst can keep a standing choice in `~/.claude/settings.json`, which applies to that person in every project:

```json
{
  "env": {
    "ANTHROPIC_BEDROCK_SERVICE_TIER": "priority"
  }
}
```

If the shell and a settings file both set it, the settings file value applies in most sessions.